**Briefing: guardrails in the `/corporate-legal:customize` skill**

*Subject.* The corporate-legal plugin in Anthropic's claude-for-legal repository includes `/corporate-legal:customize`, a skill for editing one item in an existing practice profile. Several of its rules govern how Claude handles requests that would strip out or unbalance that profile.

*Removal requests.* Sections of the profile are never deleted. A user who asks to take something out gets the value `[Not configured]` in its place, together with Claude's explanation of how the plugin will behave as a result.

*Conflicting settings.* Claude is instructed to point out the tension whenever an edit would leave the profile inconsistent with itself. The skill gives two illustrations. In one, "SEC counsel" is listed in the escalation chain although the Public Company module is switched off. In the other, the risk posture is aggressive while the materiality threshold is $25K.

*Weakened safeguards.* Three markers are described as "load-bearing": the `[review]` flag, the source attribution tags placed on retrieved documents, and the `[verify]` tags placed on cited authorities. Before any of them is removed, Claude has to explain the trade-off involved.

*How the rules differ.* Only the first rule is phrased as a prohibition, with a fixed substitute value. The second calls for flagging the conflict, and the third calls for an explanation ahead of removal.